**Meta-summarization, the chunking method for oversized legal input**

Meta-summarization handles legal material that surpasses Claude's context window. The material can be one very long document or many related documents handled at once. A developer breaks the text into smaller, manageable chunks and sends each chunk to the Claude API separately. The summaries that come back are then combined into a single meta-summary that covers the entire document.